**`timeouts.upstream_ttfb_ms`**

`timeouts.upstream_ttfb_ms` in the Claude apps gateway's `gateway.yaml` sets how long the gateway waits for an upstream's response to start (time to first byte). For `provider: anthropic` upstreams it applies with a default of 120 seconds. Other providers get up to one hour. On gateway v2.1.295 or later, setting the option shortens that hour for streaming requests to those providers, while their non-streaming model requests keep waiting up to one hour whether it's set or not.